**My request to delete a memory on Amazon Bedrock came back with a 409. I'd passed `expected_content_sha256`, and I assumed the memory gets deleted anyway with the 409 as a kind of warning. Is it gone?**

It isn't gone. On the beta Delete a Memory endpoint of the Claude API on Amazon Bedrock, `expected_content_sha256` is a condition: the delete happens only if the memory's current `content_sha256` equals the value you sent. When the hashes differ, the whole request fails with HTTP status 409 and nothing is deleted.

To remove the memory, either send the request again with a hash that matches its current `content_sha256`, given as 64 lowercase hexadecimal characters, or omit the query parameter to delete unconditionally.